**Q: Field names for violations, missing data and conflicting data on the claude-for-manufacturing intake form?**

The worked example in the plugin's intake form contract shows three structures. A `constraint_violations` entry has `constraint`, `requested`, `plant_capability` and `source`. A `missing_register` row, for a field that was never stated, has `line_no`, `field`, `why_it_matters` and `should_have_come_from`. An `ambiguous_register` row, for a field stated contradictorily, has `line_no`, `field`, `values_found` (each value with its `source_ref`) and `why_it_matters`.

```yaml
missing_register:
  - line_no: 1
    field: packaging
    why_it_matters: "Anodized parts ship with interleaving; unpriced if unstated."
    should_have_come_from: "customer terms page"

ambiguous_register:
  - line_no: 1
    field: required_delivery
    values_found:
      - { value: "2026-11-03", source_ref: "EA-RFQ-2291.pdf:p1" }
      - { value: "week of Nov 10", source_ref: "EA-RFQ-2291.pdf:p2" }
    why_it_matters: "A week's difference decides whether current shop load can absorb it."

constraint_violations:
  - constraint: "true position on 3-axis milling"
    requested: "0.0005 in"
    plant_capability: "0.002 in demonstrated"
    source: "## Plant context, site Fairview capability"
```